# Runbook: replacing an over-scoped Compliance Access Key

**Applies to:** a Claude Enterprise organization whose Compliance API integration reads and deletes user data with a single Compliance Access Key, the scoped credential created in claude.ai.

**Why replace it:** each key should hold the fewest scopes its integration can work with. Reading and deleting belong on two separate keys, because a read key that leaks is then unable to delete anything. Editing the existing key is not an option, since scopes are fixed once a key exists.

**Who runs it:** the organization's primary owner or an organization owner.

1. Sign in to claude.ai and go to claude.ai/admin-settings/api-access, which is the **API** page under **Organization settings**.
2. Find the **Keys** section and click **Create key**.
3. Give the key a name, select `read:compliance_user_data`, and click **Create**.
4. Copy the secret, which begins with `sk-ant-api01-`, into the secrets manager right away. This is the only time the full value is displayed.
5. Repeat steps 2 to 4 for a second key, selecting `delete:compliance_user_data`.
6. Switch the reading job and the deleting job to their new keys.
7. Delete the old combined key.

To try the new read key from a shell, export it under the name that Anthropic's Compliance API cURL examples expect:

```bash
export ANTHROPIC_COMPLIANCE_ACCESS_KEY=sk-ant-api01-...
```

A Console Admin API key (`sk-ant-admin01-...`), if the same shell has one, stays in `ANTHROPIC_ADMIN_KEY`. The separate name prevents it from overwriting the Compliance Access Key, and `$ANTHROPIC_ADMIN_KEY` is the variable to substitute for Activity Feed calls made with that key.

**Never:** commit either new secret to source control or write it into SIEM forwarder configuration.